Evals in Anthropic's skill-creator are tests that check Claude does what a skill author expects for a given prompt. The author defines some test prompts, adds files if they are needed, and describes what good looks like. Skill-creator then tells the author whether the skill holds up. Anthropic said in March 2026 that the process will feel familiar to anyone who has written software tests.